**Before I add the ngrok plugin to Claude, I want to know what it can enumerate. What are its list tools?**

The ngrok plugin's page in the Claude marketplace shows twelve listing tools, all prefixed `gw_list_`:

```
gw_list_agents
gw_list_app_users
gw_list_certificate_authorities
gw_list_domains
gw_list_endpoints
gw_list_event_destinations
gw_list_event_subscriptions
gw_list_ip_policies
gw_list_ip_policy_rules
gw_list_kubernetes_operators
gw_list_secrets
gw_list_tcp_addresses
```

Going by their names, they list agents, app users, certificate authorities, domains, endpoints, event destinations, event subscriptions, IP policies, IP policy rules, Kubernetes operators, secrets and TCP addresses. Events have two tools, one for destinations and one for subscriptions, and IP policies are listed separately from IP policy rules.